**Does `with` work on a Python browser driver?**

*I prefer context managers to manual cleanup. Can I open a provider's driver that way, and what has to be indented under it?*

A provider's driver for the browser toolset (beta) in Anthropic's Python SDK can be opened as a context manager. Two things belong inside the block: the call that creates the tool runner and the loop that iterates over its messages.

```python
from anthropic import Anthropic
from example_browser_provider import ExampleBrowser  # made-up provider

client = Anthropic()
with ExampleBrowser() as browser:
    runner = client.beta.messages.tool_runner(
        model="claude-opus-5-6",
        max_tokens=1024,
        tools=[browser],
        messages=[
            {"role": "user", "content": "Open example.com and tell me its heading."}
        ],
    )
    for message in runner:
        print(message)
```

`ExampleBrowser` and `example_browser_provider` are invented placeholders, so use your provider's real class and package and follow its setup docs. The runner never closes the toolset itself.